Swapping the model ID is not the whole of moving off Claude Opus 4.5. Further changes need testing before the model's retirement, according to the deprecation notice Anthropic published on November 23, 2026. For the list of those additional changes, the notice refers developers to the migration guide.